`tool_choice` type `auto` is the setting to use when a particular tool should be called on Claude Fable 5.2 or 5.1, Claude Mythos 5.2 or 5.1, Claude Opus 5.6 or 5.5, or Claude Sonnet 5.6 or 5.5:

```json
{"tool_choice": {"type": "auto"}}
```

The prompt names the wanted tool, and `strict: true` provides arguments that are valid against the schema. Structured outputs are the other option. The types `any` and `tool` are unavailable on these eight models, where the Claude API returns a 400 for them.